**Claude Code won't offer my Pro account at login**

*I'm new to this. I installed Claude Code a while ago, and now I can't find any choice to sign in with my Claude Pro account. Did I break something?*

When the option to authenticate with your preferred Pro, Max, or Ultra account is missing, update Claude Code and sign in again, in this order:

1. Inside Claude Code, run `/logout` to leave your active session completely.
2. In the terminal, run `claude update`.
3. Restart the terminal completely, which is needed for the change to take effect.
4. Run `claude` and pick the correct account.

After step 4 you should be using Claude Code under the account that holds your subscription.